A fantasy role-playing game rewrites Claude's instructions whenever the player enters a new region. It also swaps the available tools and lets players edit what they said earlier. The developer then runs into problems with the reasoning saved from previous turns.

In the Claude Messages API, that saved reasoning lives in thinking blocks, which the app sends back with the history so that Claude keeps its earlier work. Three kinds of change can make later thinking blocks invalid: changing the system prompt, changing the tools, and changing earlier messages. The game does all three.

An ordinary continuation appends the whole response and then a new user message, leaving what came before as it was. Where the game needs to alter history, the preserved thinking rules on Claude Platform define which edits are safe, and the developer should check each edit against them.